**`query()` and error results in TypeScript streaming input**

The loop over `query()` in the TypeScript Claude Agent SDK throws when the last response of a streaming-input session ends in an error result. It yields that result message first and throws afterward, so wrap the loop in `try`/`catch`. An error result for an earlier response doesn't throw while the async generator passed as `prompt`, named `messages()` below, still has messages to send.

```typescript
try {
  for await (const message of query({ prompt: messages() })) {
    if (message.type === "result") {
      console.log(message.subtype);
    }
  }
} catch (error) {
  console.error(error);
}
```